Deployment and config descriptors, as the code-modernization plugin's modernize-preflight command uses the term, are files such as JCL, CICS CSD, `web.xml` or route configs, and cron and scheduler definitions. The command looks for them, or the stack's equivalents, during Check 4 (Source completeness). It states that when they are absent, working out a legacy system's entry points and the code-to-storage join, meaning the link between code and the storage it uses, is guesswork.